Two services at a résumé-formatting startup run on the Claude API, and the developer hoped that reusing repeated input would cut the cost of both. His estimates came out tiny, and he suspects a mistake in the arithmetic.

The numbers are plausible. Prompt caching re-bills input that is shared and byte-stable across requests at the model's cache-read rate, and its savings ceiling (the most it could still save) is honestly small on two kinds of workload. The first is mostly unique per-request payload. His parser sends two lines of instruction plus a different résumé every time, and unique payload can never cache. The second is already well cached. His interview-practice chat had caching added earlier and gets frequent hits, so little of its stable input is still billed at the base rate. Caching should stay on there, and further savings have to come from other levers.